A freelance bookkeeper has linked a client's accounting software and dislikes answering questions that the software could answer itself. The currency and locale rule in Anthropic's Small Business plugin tells skills to read country, currency and financial year end from the ledger before asking the owner. When a ledger connector, the link to the accounting system, is live, the organisation record carries those values. The rule names these calls:

- QuickBooks: `company_info`
- Xero: `get_organisation_info` and `get_organisation_financial_year`
- MYOB: `myob_get_financial_year_dates`
- NetSuite: `ns_getSubsidiaries`
- Zoho Books: `get_organization`

Field names differ from one connector to another. The rule therefore tells a skill to pull what the connector exposes and ask only for what it does not. If the bookkeeper's connector supplies two of the three values, the skill should ask only for the third.